**Q: A skill at `skill://acme/billing/refunds/SKILL.md` links to `references/GUIDE.md`. I resolved the link from the start of the `skill://` URI and got nothing. What's the base?**

The base is the skill's root, which is the directory containing `SKILL.md`, not the scheme root. In SEP-2640, the MCP Skills Extension created on 2026-04-23, internal references within a skill are relative paths, as in the filesystem form of the Agent Skills specification. An MCP client resolves them exactly as it would resolve a filesystem path.

For your skill, the root is the `refunds` directory, so the link resolves like this:

```
Skill file: skill://acme/billing/refunds/SKILL.md
Reference:  references/GUIDE.md
Resolved:   skill://acme/billing/refunds/references/GUIDE.md
```

Read the resolved URI with the standard `resources/read` method.